A developer studying Anthropic's teaching skills notices that rewording a quiz question to remove one flaw can introduce another. He asks how the process avoids endless tinkering, and whether teachers see the rough drafts.

The k12-check-for-understanding skill runs two gates on every item: one for exactly one defensible answer, and one confirming that each distractor (intended wrong choice) is reachable by a student's reasoning. Afterward it tells Claude to fix what the gates found, rewrite both the student handout and the teacher guide, and re-run the gates on anything changed. The re-run is needed because a repaired stem can break a distractor that was fine before.

If an item still fails, the instruction is to "replace it rather than patch it again". Both files are rewritten in place in `$OUTPUT_DIR`, so the fixed version is the first one the teacher sees.